**Chapter: the second half of an MCP tunnel compromise response**

A compromise response for an MCP tunnel in Claude Enterprise shuts the tunnel down and then replaces it. The early steps archive the tunnel and stop the tunnel stack, the software that you run in your own cluster or host. Four stages follow, in this order:

1. An Owner (Owner or Primary Owner) removes the connectors.
2. You notify Anthropic and investigate.
3. You delete the stored credentials.
4. The Owner and the engineer who runs the stack set up a new tunnel.

**Connectors.** Custom connectors that point at the old tunnel domain have no place in the replacement, which uses new URLs. The Owner opens Organization settings > Connectors (https://claude.ai/admin-settings/connectors) and removes each of them. When they are already gone, the stage is skipped. The connectors are added again in stage 4.

**Notification.** The report goes to your Anthropic account team. Archiving doesn't revoke a tunnel's tokens, so the Owner revokes them separately, except on a tunnel whose banner said "This is a beta tunnel." Any revoke that failed belongs in the report.

**Investigation.** An intruder who has the connect token and a certificate's private key can run a proxy that Anthropic trusts and read your requests. The response therefore extends to the servers behind the tunnel. List every server that the tunnel routes to, and count any authorization server among them. For each one, rotate the OAuth tokens and secrets that it issued. Then read two sets of logs for activity that you don't recognize: the stack logs that the engineer saved early in the response, and the logs of your MCP servers.

Credential deletion and the new setup come only after these two stages.